An on-call lead, Ibrahim, keeps long troubleshooting prompts in a wiki. During an incident, engineers copy a prompt, open a terminal, start Claude Code and paste it in. He would rather give them something to click.

Claude Code deep links do this. A link of the form `claude-cli://open?q=…` opens Claude Code with the query pre-filled as the prompt:

```text
claude-cli://open?q=Check%20the%20failing%20deploy
```

Claude Code 2.1.85 (March 26, 2026) extended deep link queries to up to 5,000 characters, so each of Ibrahim's prompts has to stay within that limit. The same release added a "scroll to review" warning for long pre-filled prompts, which his engineers should expect to see. Version 2.1.84 (March 26, 2026) made `claude-cli://` links open in the user's preferred terminal instead of whichever terminal happened to be first in the detection list.